**"Classifier fallback and billing for Claude Fable 5"**

Alexander Bricken, Mahesh Murag and Mikaela Grace wrote this Claude Cookbook recipe, dated June 2026. It shows how to detect when a safety classifier blocks a request on Claude Fable 5 and how to fall back to Opus 4.8. Two routes are covered: server-side fallback and SDK-based client-side fallback. The recipe also goes through streaming behavior and the billing changes that were new when it was published.